**A conversation about the second turn**

Two developers are looking at input costs for a tutoring chat built on Claude Opus 5.5 with thinking enabled, meaning that Claude reasons before each reply.

*Mara:* The first turn makes sense. Opus 5.5 charges $4 per million input tokens and $20 per million output tokens. A 2,000-token prompt is $0.008, the 500-token answer is $0.01, and 3,000 tokens of thinking are $0.06, the largest share. Why does input jump on turn two?

*Idris:* Those 3,000 thinking tokens return as input, next to the prompt and the answer.

*Mara:* We only received a short summary.

*Idris:* A block that stays in the context is measured by the full thinking behind it. The summary's length plays no part. Which blocks are kept depends on the model, and any block that the Claude API strips or drops costs nothing.

*Mara:* Is anything else in the request that we didn't write?

*Idris:* While thinking is active, the API adds a system prompt to support it.

*Mara:* How do we pay less for the old thinking?

*Idris:* Prompt caching is one route. Earlier turns, thinking included, are then billed at the cache read rate, which varies by model. We have to leave the thinking settings unchanged so that the cache keeps matching.

*Mara:* And the other?

*Idris:* Thinking block clearing, which removes blocks from earlier turns. It has two costs: Claude no longer has that reasoning, and the cache misses from the first block that was cleared.